**Fixed context and on-demand detail in Claude API agents**

An agent built on the Claude API starts each request with some fixed context, such as tool schemas (the definitions that tell Claude how to call each tool) and standing instructions. As the agent gains abilities, this fixed part can grow far beyond what any single request uses. Two features address that growth in the same way: they keep the fixed context small and bring in detail when it is needed.

**Tool search** handles tool schemas. It fits an agent that has many tools available while only a few matter for a given request. Instead of placing every schema in context upfront, the developer lets Claude search the tool set, and Claude loads just the schemas that are relevant.

**Skills** handle instructions. A skill is a folder containing a `SKILL.md` file with guidance for one kind of task. By default only the skill's description occupies context. Claude reads the whole file once a task calls for it.

Tool search has a second benefit, which concerns prompt caching. The cache depends on a prefix match, and adding or removing tools partway through a session invalidates it. Tool search appends the definitions it finds and does not swap out the existing ones, so the prefix that is already cached survives the discovery of new tools.

| What has grown too large | Feature | What loads on demand |
| --- | --- | --- |
| The tool set | Tool search | Relevant tool schemas |
| The task instructions | Skills | The full `SKILL.md` |